# Troubleshooting: an MCP tunnel is missing from the Console, or can't be archived

These entries apply to MCP tunnels on Claude Platform, a research preview feature that connects Anthropic to MCP servers in your private network.

## The tunnel is not in the list

**Check the workspace.** A tunnel is scoped to one workspace, the one that was selected when it was created. On the MCP tunnels page (`platform.claude.com/workspaces/default/resources/mcp-tunnels`), switch to that workspace with the picker in the sidebar. Archiving depends on the same step, because you must select the tunnel's workspace before using its row menu.

**Check the filter.** A colleague may have archived the tunnel. Archived tunnels stay visible when the list is filtered by **Archived** or **All**, so try either filter before concluding that the tunnel never existed.

## The tunnel turns up as archived and you still need it

Archiving is permanent, so the tunnel cannot be restored. Create a replacement with **New tunnel**, which is assigned a domain automatically. The new tunnel needs an active CA certificate before it can accept connections, and a tunnel stack (the software inside your network that dials in with the tunnel token) before traffic flows. On a Kubernetes cluster, install the stack with the Helm chart that Anthropic provides. On a single host, deploy it with Docker Compose.

## You can see the tunnel but cannot archive it

Your role is the likely cause. The developer role grants view access to the **MCP tunnels** page and tunnel details only. Ask someone with the admin role in your organization to open the tunnel's row menu and select **Archive**.